Getting Zapier ready for a plumbing, HVAC, roofing, electrical, cleaning or landscaping business involves two connections in one Claude marketplace plugin. The first is to Jobber, Housecall Pro, ServiceTitan or JobNimbus, and the second is to a single source of leads. Making those connections is the role of `home-services-setup`, a component included in Zapier for Home Services.